**Reusing my live resume builder for batches**

*I have a helper that builds resuming requests for Claude's `/v1/messages`, and it always turns streaming on. Can I point it at Message Batches unchanged?*

Turn streaming off first. The Message Batches API doesn't support streaming, so a request that carries a Resumable Messages (beta) token back in a new batch must not be streamed. The continuation reaches you as a result once that batch ends. Inside the request's `params`, the token travels like this:

```json
"resumption": { "type": "enabled", "token": "Er0BCkYIBxgC..." }
```

Create the batch with the `resumption-2026-10-08` beta header. Feed this path only with turns that paused in a batch, since switching endpoints might fail with `resumption_token_unusable`.